**A locked toggle and an empty list of notes**

Priya, a grant writer, opens her settings one morning and finds that everything Claude had learned about her writing preferences seems to be gone. The control she would use to bring it back won't move.

This is how Claude Desktop on third-party (3P) looks when an administrator has turned off memory for everyone by adding `mcp__memory` to `disabledBuiltinTools`, an entry that works in version 19.9903.0 or later. In **Settings > Your Claude**, the **Use memory in sessions** toggle is off and locked, with the line "Your organization manages this setting." **Claude's memory** lists no notes.

Nothing was deleted by the entry. Her notes, the Markdown files in which Claude recorded her preferences and corrections, stay on her device. Claude uses them again once the administrator removes the entry.